**A saved or synchronized plugin version that members don't have yet**

After a save in claude.ai or a Git synchronization, a Claude Enterprise plugin may hold a new version while `served_version_id` still points to the earlier one. This can happen when content scanning is on, for organization-owned and member-owned plugins alike. Even a plugin pinned to a chosen version can see it with a claude.ai save. Where an unpinned organization-owned plugin does not hold the version back, members get it immediately. The Plugins API describes the held-back version as waiting for its content scan.